# Test plan: the final response of a resumed turn

**Scope.** These tests cover the handler that runs after our client stops resuming. The client uses Resumable Messages on the Claude API, a beta feature (header `resumption-2026-10-08`) in which a paused turn continues when the client returns a resumption token. Each fixture is a response with no `available` token in `stop_details`, so the handler branches on `stop_reason`.

| # | Fixture | Expected behavior |
| --- | --- | --- |
| 1 | `end_turn` | The turn is closed. Its `content` joins the existing `assistant` message, and no second `assistant` message appears. |
| 2 | Next `user` message after case 1 | The request carries no resumption token. |
| 3 | `tool_use` | The handler routes to the logic for that stop reason. |
| 4 | `max_tokens`, `server_timeout`, `pause_turn`, `model_context_window_exceeded` | Each value routes to its own handling, not to the `end_turn` path. |
| 5 | `refusal` with tool calls | The handler follows the refusal logic and runs zero tools. |
| 6 | `schema_enforcement_failed` with tool calls | The response is discarded, nothing is appended, and zero tools run. |
| 7 | Stop inside a `text` block, with `content` empty | The handler doesn't fail, and partial text can be shown. |
| 8 | Stop inside a block at `refusal` | The partial output is not shown. |

**Notes for fixture authors.** Case 6 is rare in production, so a fixture is the practical way to exercise it. For case 7, remember that `content` omits a block that was cut off. Write two variants: one that reads the partial text from `incomplete_content`, and one that collects it from the block's stream events.